**Four mistaken beliefs about promptable offerings on Claude Platform**

On Claude Platform, a product is a promptable or non-promptable offering depending on what its end customers (its users) can do. The beliefs below lead to wrong classifications.

**"An assistant for architects is too specialized to be promptable."** A general-purpose assistant is promptable when end customers can ask anything and get Claude's answers as written. Building it for one profession does not remove it from that category.

**"It only covers the customer's own company documents, so it's non-promptable."** A domain or company-data assistant is promptable if end customers can ask in their own words and get Claude's answers as written, even when it covers one field or only their company's documents. It is non-promptable only if three conditions hold together: it answers solely from sources you control, it checks each reply against them, and it declines everything else.

**"Any assistant that takes open questions has to be promptable."** The typical airline support assistant takes questions in the traveler's own words and is non-promptable because of limited output. Its answers come only from the airline's flight data, policies, and the customer's bookings. Each answer is checked against those sources before display, and other requests are declined.

**"In our app builder, the agents do the talking, so customers aren't prompting."** An agent or app builder is a promptable offering. End customers write the instructions for agents of their own, and they receive whatever those agents produce.